**Pull request description: re-enable dynamic workflows for the repository scanner**

*Background.* The scanner is a Claude Managed Agents (beta) agent. Its `multiagent_20261001` block currently stores `workflows` as `{"type": "disabled"}`. We want it to start workflow runs again, so that a whole-repository scan is divided among many agents.

*What changes.* One `agents.update()` call carries two things.

1. **A new `tools` list.** The scanner has a custom tool called `ant__grep`, renamed here to `repo_grep`. This can't wait for a follow-up: while an agent holds a custom tool with the `ant__` prefix, the only update it accepts is one that sends `tools` without such a name. The rename also unblocks session creation, because a new session whose agent has that tool after overrides is refused with a 400. Sessions that already exist aren't stopped by the rule.
2. **The `workflows` member, with `type` set to `enabled`.** It is written out in full, `inline_agents` and `predefined_agents` included. Going from `disabled` to `enabled` changes the member's `type`, and in that case the API replaces the member whole and doesn't merge into it.

*What stays.* The outer type remains `multiagent_20261001`, the same as the stored one, so the API merges the block level by level. Had we sent another type, the entire block would have been replaced.

*For reviewers.* Please confirm that every object inside `multiagent` has a `type`, which the merge requires. Later updates that touch only the system prompt can leave `multiagent` out, and the agent keeps all of it.